A `provider "anthropic"` block with no `profile` argument takes its Claude API credential from the environment. Each login activates its own profile, so once you run `ant auth login --profile research`, the block shown here uses the research profile too, unless an environment variable sits earlier in the credential lookup order. Should that profile's organization differ from the block's `organization_id`, Anthropic's Terraform provider raises an error and no plan or apply takes place. `ant profile activate default` restores the earlier profile.

```hcl
provider "anthropic" {
  organization_id = var.organization_id
}
```